**One typo sends the app to the sign-in page**

Priya, a developer at a game studio, typed her Claude settings into a local file late at night. The next morning the app asks her to sign in to claude.ai as though she had configured nothing.

In Claude Desktop on third-party (3P), the standard claude.ai sign-in screen means the configuration was not read, and the `inferenceProvider` key is a common culprit. Priya should check three things:

- The key is present.
- Its name is spelled exactly `inferenceProvider`.
- Its value is one the app recognizes.

Where the value lives matters. An unrecognized value leads to the sign-in screen when it is in the local configuration file or in Windows policy under `HKCU`. The same mistake in a macOS configuration profile, in Windows policy under `HKLM`, or in the root-owned policy file on Linux produces a configuration error instead.